**We're on Claude Enterprise and have Claude for Intune set up for our iPhones. If I choose "Block unmanaged apps," that app should keep working while the other Claude mobile apps are shut out. Have I got that right?**

You have. Block unmanaged apps is one of three options in the Mobile app restriction menu in Claude's Organization settings, and it allows only Claude for Intune to reach your organization. Two conditions come with that exception: Claude for Intune is for iOS, and it applies on Enterprise plans that have set it up. Your organization meets both. The other two options in the menu are No restriction and Block all mobile apps.